**Anthropic's strategy for long contexts**

"Best practices for prompt engineering for 2026," the Anthropic guide dated November 10, 2025, gives a placement strategy for working with long contexts. It recommends structuring the information clearly and putting the most critical details at the beginning or end. For complex tasks, the same guide suggests considering whether focused subtasks would improve the quality and reliability of each component.